Nadia maintains an internal add-on that her company's sales team relies on, and she has just finished revising its files. She wants to ship the revision from her release script. The add-on is a Plugin owned by her organization, and the Claude API's organization endpoints include one built for this job, called Create Plugin Version:

```
POST /v1/organizations/plugins/{plugin_id}/versions
```

Her script puts the Plugin's identifier in place of `{plugin_id}` and uploads the files that make up the new version. The request adds a version to the existing Plugin. Create Plugin Version is meant for organization-owned Plugins, which is the kind Nadia looks after, so it fits her case directly.